A crossword publisher notices that its agent's puzzle packs stop being graded after three rounds, although some criteria are still unmet. Nobody on the team remembers choosing three, and an editor proposes allowing fifty rounds.

The packs run as outcomes in Claude Managed Agents (beta): a `user.define_outcome` event supplies a task and a rubric, and the harness iterates, grades and revises. The optional `max_iterations` integer limits that loop. When it is left out, it defaults to 3, which explains what the team sees. Fifty is out of range, because the highest allowed value is 20.

```python
client.beta.sessions.events.send(
    session_id=session.id,
    events=[{
        "type": "user.define_outcome",
        "description": "Assemble this week's puzzle pack",
        "rubric": {"type": "text", "content": RUBRIC_MD},
        "max_iterations": 20,
    }],
)
```

This Python call sets the ceiling. At the cap, the grader's result is `max_iterations_reached`, and the agent may run one final revision before the session goes idle.